Positions for video elements in a Zoom Meeting SDK Custom UI app on Windows are measured against the video container that holds them. Screen coordinates and parent window coordinates are not the reference, according to the key gotchas in the partner-built Zoom plugin's example (anthropics/knowledge-work-plugins). The rule covers the rectangles handed to `SetPos()`, such as this one for a gallery tile:

```cpp
RECT r = { i * elemWidth, activeHeight, (i+1) * elemWidth, totalHeight };
galleryElements[i]->SetPos(r);
```